**Content the Zoom Cobrowse SDK does not synchronize**

The Zoom Cobrowse SDK, which lets an agent view a customer's web page, leaves six kinds of content unsynchronized. They are HTML5 Canvas elements, WebGL content, audio and video elements, Shadow DOM, PDFs rendered with Canvas, and Web Components. The `zoom-cobrowse-sdk` skill in the partner-built Zoom plugin (anthropics/knowledge-work-plugins) lists these among the SDK's known limitations, under synchronization limits.